**Q: Claude Code's first attempt is often just okay. Do experienced users accept it and patch things by hand, or is there a way to get something better?**

The Claude Code team's advice is not to accept the first solution. Push Claude to do better with prompts like these:

- "Grill me on these changes and don't make a PR until I pass your test." This forces Claude to validate your understanding before shipping.
- "Prove to me this works." Have Claude diff behavior between `main` and your feature branch.
- "Knowing everything you know now, scrap this and implement the elegant solution." This is useful after a mediocre first attempt.

For the "just okay" result you describe, the third prompt is the closest fit.